Sometimes a counterexample kills the general lemma behind a proof, yet the specific conclusion still holds up numerically. That combination signals hidden structure in the particular case, and the verifier's next job is to locate it. A correct argument will depend on the hidden structure, with the false lemma playing no part. This guidance comes from verifier_patterns.md in the math-olympiad plugin (anthropics/claude-plugins-official), where it is the instruction for running Pattern 40, "One-line-proof-too-clean".